**Decision guide: setup binary or your own PKI for MCP Tunnels certificates**

MCP Tunnels (private beta) protects traffic between Anthropic's backend and your MCP Gateway with an inner TLS layer. That layer needs a CA certificate registered with Anthropic and a server certificate signed by that CA. There are two ways to get them.

**Choose the setup binary if you have no reason to issue the certificates yourself.** The binary runs inside the gateway container. On Docker Compose you invoke it as `docker compose run --rm setup <subcommand>`, and on Kubernetes it runs as a Helm hook and CronJob. Its `setup init` subcommand does the whole job: it creates a tunnel through the Tunnels API, generates a CA and a server certificate, registers the CA, and writes all outputs. The results are compliant automatically. You get an ECDSA P-256 CA that is valid for 5 years and an RSA 4096-bit server certificate with a wildcard SAN that is valid for 90 days.

**Choose your own PKI if your organization issues its certificates that way.** The manual requirements then apply to you. The CA certificate, uploaded via `POST /v1/tunnels/{id}/certificates`, must pass this checklist:

- It is a single certificate, PEM-encoded, and no larger than 8 KB.
- Its BasicConstraints extension says `CA:TRUE` and is marked critical.
- It has a SubjectKeyIdentifier extension.
- Its KeyUsage includes `keyCertSign`.
- It is within its validity period.
- Its key is RSA 2048-bit or larger, or ECDSA P-256 or larger, and its signature is SHA-256 or stronger.

The server certificate has requirements of its own, including a direct signature from a CA registered on the tunnel and a SAN that matches the route hostnames.